A violin teacher hasn't linked her mail account to Claude and wonders whether help with her inbox is worth anything without that link. The inbox-manager skill in Anthropic's Small Business plugin says it is. When there is no connector, meaning no connection to the owner's mail tool, Claude produces the same digest, its short email summary, with a different last line. The drafts become the deliverable, offered as in the skill's example:

```
Here are the 11 drafts, ready to copy into your mail client. Want them as
one file or one at a time?
```

The skill calls this a complete outcome, not a degraded one, because the owner still skipped the hour of triage and the hour of writing.